Retrieval Augmented Generation (RAG) takes more implementation work than placing a whole document in a Claude API prompt. It requires a preprocessing step that splits documents into chunks, meaning smaller pieces of text. It also needs a search mechanism that can find the chunks that are "relevant" to a user's question, since only those chunks are sent to Claude.